An engineering professor has two units drafted: one on deciding how AI should figure in a project, another on working with it exchange by exchange. He worries that students will see them as unrelated topics, or as competing methods.

Claude Academy's Teaching AI Fluency course treats the two as nested systems. The Delegation-Diligence loop, used for responsible design and decision making, sets the strategic direction and creates the container. The Description-Discernment loop, the moment-to-moment craft of building shared context with AI, fills that container with rich, iterative, tactical interaction. The professor can present a capstone project this way. A team's strategic decisions about AI in the project form the outer layer. The team's many conversations with the AI take place inside it, as tactical work within the direction those decisions set.